Picture a triage script that reads closed investigation requests from the Case bucket and logs why each one ended. For Enterprise Frontier Safeguards (beta), the script has to handle a missing reason: a closed Safety Case file may have `status.reason` set to `null`, and that can occur even when Anthropic holds the team's response. The file alone then leaves the question unanswered. Teams on Claude Platform can get the answer from a source that always supplies a reason, the Safety Cases API.